**Four errors outside the "archived" and "not found" groups**

Ten of the 14 failed-run errors that the Anthropic Terraform provider lists for a paused deployment are either "archived" errors or "not found" errors, five of each. Four are left over: `unknown_error`, `self_hosted_resources_unsupported_error`, `organization_disabled_error` and `mcp_egress_blocked_error`. Like the other ten, these appear in the `anthropic_beta_deployment` data source as nested attributes of `paused_reason.error.error`.

```text
paused_reason.error.error
  unknown_error
  self_hosted_resources_unsupported_error
  organization_disabled_error
  mcp_egress_blocked_error
```